Must you bring both a bucket and a key to use Enterprise Frontier Safeguards (EFS, beta) on Claude Platform on AWS? Only the bucket is compulsory. Skip the key, and Anthropic's own managed key serves the workspace. Supplying one has costs worth weighing: some features turn off, and the attachment is permanent once saved. Check the limitations that apply to customer-managed keys first. If you still want your own key, you attach it through the **Encryption key** setting for the workspace on the Claude Console's Data retention page.